**Incident review: sessions stopped after a Claude Tag guest policy update**

*Product:* Claude Tag API, in beta for Claude Enterprise organizations only.

*What happened.* An admin script called Update Slack Channel on a busy design channel with this body:

```json
{"settings": {"guest_policy": {"type": "channel_only"}}}
```

The call succeeded, and soon afterward people saw that their running sessions with Claude had ended.

*Cause.* Changing the guest policy on a channel can end that channel's running sessions, even when Set Up Slack Channel makes the change. The sessions end in the background and the response returns without waiting, so the script logged success first. The same change on the workspace would have ended nothing right away, though a session in a channel that inherits the policy can end when its next message arrives.

*What the setting does.* While a Slack guest is in the channel, the policy covers everyone there. With `allow` (**Full access** in claude.ai) Claude answers, with `restrict` (**Restrict**) it doesn't, and with `channel_only` (**Channel only**) it answers using only the Bundles attached to that channel. An organization that doesn't have `channel_only` gets `400` for this request.

*Other findings.*

- The script skipped channels with no guest, assuming that the policy had no effect there. In channels shared through Slack Connect or across an Enterprise Grid, guest restrictions can apply with no guest present.
- An early draft added the `include_inherited` query parameter to the update and got `400`. Setup and update responses always hold stored values. The values that apply after inheritance come from a separate `GET` with `include_inherited=true`, which should be sent again if it returns `503`, meaning that the API couldn't read a level.

*Action.* Channel-level guest policy changes now run outside working hours.